An IT lead at a design agency wants to delete a dead entry from the Office add-in configuration but hesitates. Her colleagues use Microsoft 365 from Claude Desktop, and she fears the cleanup will cut them off.

It won't. The entry is Anthropic's hosted Microsoft 365 connector, which isn't supported in the Claude for M365 add-ins on a third-party platform such as Vertex AI or an LLM gateway. The add-ins list their connectors in `mcp_servers`, while Claude Desktop reads its own key, `managedMcpServers`. Removing the connector from `mcp_servers` therefore leaves Claude Desktop unaffected.

The separation also explains something she noticed earlier. Microsoft 365 entries that the Enterprise Admin Console sets up for Claude Desktop never show up in the add-ins' "Connectors" menu, because the add-ins skip those entries.